**Q: I built the MCP Inspector's test servers and typed in the port from the config, but I can't connect. What am I missing?**

The server may be on a different port. When the config's port is already in use, an MCP Inspector composable test server binds the next free port. It prints its actual URL on stderr, so copy that instead of assuming the port.

Start the server from the root of the Inspector repository, replacing `<name>` with the config you want:

```bash
node test-servers/build/server-composable.js --config test-servers/configs/<name>.json
```

Then add the printed URL as a server in the Inspector and set the Protocol Era that matches the config: `legacy` for behavior before the 2026-07-28 MCP revision, or `modern` for behavior as of it.